**A renamed folder breaks a plugin that was already enabled**

Over the weekend, Farid tidied his team's repository of Claude Code add-ons and renamed a few folders. On Monday one add-on that teammates had switched on shows an error.

The repository is a marketplace, a catalog that Claude Code installs plugins from. Typing `/plugin` in a Claude Code session and opening the **Errors** tab shows:

```text
Plugin directory not found at path: <path>
```

Claude Code shows this for an enabled plugin that its marketplace lists by a relative path, such as `./plugins/my-plugin`, when no directory exists at that path inside the marketplace. Farid maintains the marketplace, so he can either correct the entry's `source` path to match the new folder name or restore the folder. Teammates who see the message and don't maintain the marketplace report it to him as its owner.